**A review session that must not edit files**

Ingrid wants Claude Code to review a branch on her laptop without changing files or running `rm`. Asking politely in the prompt feels too weak.

The flag `--disallowedTools` (also spelled `--disallowed-tools`) sets deny rules for a session that runs on the machine where it is started. Rules come in two kinds.

A bare tool name removes matching tools from Claude's context. `"Edit"` removes Edit, `"mcp__*"` removes every MCP tool, and `"*"` removes every tool. `EndConversation` stays while any other tool remains.

A scoped rule such as `Bash(rm *)` leaves the tool available and denies only calls that match as written.

```bash
claude --disallowedTools "Edit" "Bash(rm *)"
```

This command removes Edit but keeps Bash. Ingrid should remember that Bash commands that do not match `rm *` as written are not denied by that rule.